**Three things that break caching mid-conversation**

Editing a message from an earlier turn, waiting over five minutes before the next request, and adding 20 or more content blocks in one request can each interrupt prompt caching in a Messages API conversation with Claude. The first breaks the exact match the cache needs, the second outlasts the five-minute cache, and the third pushes the cached text too far back for the API to find. They share one symptom: the response's `usage` field shows a smaller `cache_read_input_tokens` than the turn before.